**SDK span (Anthropic PHP SDK)**

The SDK span is the middle layer of an OpenTelemetry trace when PHP code calls the Claude API from inside one of its own spans. A span is one recorded unit of work in a trace. The application's span sits on the outside, the SDK span emitted by the Anthropic PHP SDK sits inside it, and the Claude API span sits inside the SDK span. The condition for this three-level arrangement is that the SDK call is made from within the application's span.